**The `advisor_tool_result` block**

`advisor_tool_result` is the response block of the Claude API's beta advisor tool, through which the request's model consults an advisor model. The block type never varies. Its `content` is a discriminated union, meaning that a type value identifies one of three shapes: `advisor_result`, `advisor_redacted_result` or `advisor_tool_result_error`. The advisor model determines which success shape arrives, so branch on the type of `content`. In Python, with `response` from `client.beta.messages.create(...)`:

```python
for block in response.content:
    if block.type == "advisor_tool_result":
        if block.content.type == "advisor_result":
            print(block.content.text)
        elif block.content.type == "advisor_redacted_result":
            print("encrypted advice")
        elif block.content.type == "advisor_tool_result_error":
            print(block.content.error_code)
```